**Q: I thought Claude in a GitLab pipeline was just a review bot. Can it do more than that?**

Considerably more. In a GitLab pipeline, Claude Code (through the beta GitLab CI/CD integration) can:

- create and update merge requests (MRs) from issue descriptions or comments
- analyze performance regressions and propose optimizations
- implement features directly in a branch, then open an MR
- fix bugs and regressions identified by tests or comments
- respond to follow-up comments to iterate on requested changes

For instance, with mention-driven triggers enabled, the comment `@claude fix the TypeError in the user dashboard component` leads Claude to locate the bug, implement a fix, and update the branch or open a new MR.